# Deciding whether a system is connected: the `/pre-meeting` skill

The `/pre-meeting` skill in Anthropic's Claude for Financial Advisors plugin builds a client review prep document from an advisor's connected systems. Before pulling data, it has Claude decide which systems are callable, weighing the evidence as follows.

**Are the system's tools in Claude's tool list?** Then the system is connected and callable, and Claude uses it. Claude's own tools are the check that decides.

**Are they missing from the list?** If the session offers `ToolSearch`, tools can be held back until it loads them, so Claude searches by the system's own name for every data source whose tools aren't listed. Tools that come back are callable. If the session offers no `ToolSearch`, nothing is held back and the tool list is complete.

**Did the advisor say the system isn't connected?** That doesn't settle it, since, as the skill puts it, advisors have usually forgotten what they connected during onboarding. Claude looks first, and reports any gap as its own finding rather than as the advisor's statement.

**Did `ListConnectors` come back empty?** The skill warns that it can answer "No installed connectors found" in a session with several live, working connectors, and that some clients render a user-facing card instead of returning data. It can explain a gap but cannot establish one. Empty means unknown.

**Did `ListConnectors` return entries?** Claude reads `enabledInChat`, not `connected`.

| Entry | Meaning |
| :--- | :--- |
| `connected: true` with `enabledInChat: false` | Authenticated but switched off for this chat; tell the advisor they can enable it there |
| `connected` missing or `null` | Unknown, not disconnected |